To get one day of skill usage for a Claude Enterprise organization, write the day as a UTC date in YYYY-MM-DD form, such as 2026-04-15, and pick a day on or after 2026-01-01. That value goes in the `date` query parameter of `GET /v1/organizations/analytics/skills`, the beta Get Skill Usage endpoint of the Claude API, which needs a `read:analytics` key. A single-day request leaves out `starting_date`, because the range parameter and `date` are alternatives that are not used together.